A site reliability engineer's deployment script has died halfway through, and his draft message to Claude Code reads "it crashed." Anthropic's agentic coding guide says vague descriptions like this waste iterations, a problem it calls the context gap. It recommends sharing comprehensive error information: the full error message, the stack trace and the specific action that triggered the failure. He can copy and paste terminal output, browser console errors or IDE error panels directly into the Claude Code session. The guide also says to document the complete environment, including the operating system, language versions, framework details and relevant dependencies. Its reason is that Claude Code needs to understand the technical stack to provide accurate solutions.